`$client->beta` is the property of the Anthropic PHP SDK client under which the Claude Managed Agents resources are found. Three of them carry the basic workflow, and each offers a `create` method: `$client->beta->agents` for agents (which hold `model`, `system` and `tools`), `$client->beta->environments` for environments, and `$client->beta->sessions` for sessions, which reference an existing agent. The `$client` variable is an instance of `Anthropic\Client`.

```php
use Anthropic\Client;

$client = new Client();
$environment = $client->beta->environments->create(
    name: 'my-dev-env',
    config: ['type' => 'cloud', 'networking' => ['type' => 'limited', 'allow_package_managers' => true, 'allow_mcp_servers' => true]],
);
```